**Q: If we disable someone in our identity provider, when do they lose their Claude apps gateway session? And how do sessions stay alive in the first place?**

Sessions are renewed with refresh tokens, which let the gateway extend a developer's session silently. Once the identity provider (IdP) disables a user and refuses the next refresh, that user's session ends within `ttl_hours`, the session lifetime setting.

To get a refresh token, the gateway requests the `offline_access` scope by default. If your IdP requires explicit consent for offline access, configure the OAuth client to allow it. Google Workspace is an exception, since it ignores `offline_access` and needs `oidc.scopes: [openid, profile, email]` with `oidc.extra_auth_params: { access_type: offline, prompt: consent }`.